**Q: Am I right to assume that a prompt written by Anthropic's generator can still miss, so I may need to adjust it by hand?**

Yes. In its May 20, 2024 announcement of the prompt generator in the Anthropic Console, Anthropic said the generated prompts do not always produce perfect results. Its claim about quality was specific: the generated prompts often outperform prompts hand-written by people who are new to prompt engineering. That comparison is with newcomers, and the word is "often". The generated templates are editable, so when one falls short you can quickly tweak it for better performance.